`data-consolidate` is a Core skill in Claude for Manufacturing, an Anthropic plugin for Claude. It reads the plant's export folder along with whatever systems are connected and joins the data on identifiers the plant already uses: part number, production work order, sales order, lot, asset and supplier. It returns one workbook and a report that names every record that did not match and says what to do about it. No connector is required to run it, since the plugin treats scheduled exports as the designed path and not as a fallback.